How hard to push Claude 4 or a later model toward calling several tools in one response depends on the results so far. A light nudge is one system prompt sentence: "For maximum efficiency, whenever you need to perform multiple independent operations, invoke all relevant tools simultaneously rather than sequentially." When the default still yields too few parallel calls, the recommended step up is a longer system prompt block enclosed in `<use_parallel_tool_calls>` tags.